**When does `report.html` get rebuilt, before or after the results are checked?**

After. Each round of `/claude-api hillclimb` runs in this sequence:

1. The main session applies the change and records it in `vN/change.*`, where `vN` is the round's directory.
2. The eval runner is launched, as a background `Bash` call except in a one-shot `-p` run, where it stays in the foreground.
3. Its output is verified on disk: N×R rows (cases × repetitions) in `vN/results.jsonl`, plus `vN/summary.json`.
4. The report builder, full or lite, regenerates `report.html`, and you are told the score and the path.
5. The next change is chosen, through `AskUserQuestion` if your agreed check-in cadence calls for it now, and otherwise it is stated and the loop proceeds.